Step 1 of the `international-expansion` skill, in Anthropic's employment-legal plugin (claude-for-legal repository), is information gathering. Claude is told to ask every intake question in a single block and wait for answers. The questions cover the country, the roles, hires planned in the next 12 months and the first start date; any local legal entity, past or planned use of an employer of record (EOR), tax or finance involvement and local outside employment counsel; and whether this is a long-term commitment or a market test, plus which executive sponsor makes the structure decision.